The Clangd LSP plugin integrates clangd, the official LLVM/Clang language server, into Claude Code. Its marketplace listing says that with the plugin, Claude will have access to enhanced code understanding for C and C++. The listing gives two examples of what a user can then ask: "What's wrong with this function?" and "Find all references to this struct." Using the plugin requires clangd to be installed on the system.